**`pause_turn` and server tools**

`pause_turn` is a stop reason, one of the values that can appear in the `stop_reason` field of a Claude API response. It is tied to server tools: the API might return it when a request uses one, web search being an example. The response that carries it is paused. To resume, make a subsequent request that passes the paused response back as-is, with no edits to it.